**Who decides how long chat content stays retrievable?**

*New to the Claude Compliance API. Activities last 6 years, so do the chats and files they mention last 6 years too?*

No, content has a separate horizon. Chat, file, and project content is kept according to your organization's claude.ai retention policy, which your organization controls, and a user can delete it sooner. The 6-year figure belongs to Activity Feed records.

Compare that policy with your eDiscovery horizon, meaning how far back you may need to produce records. If the policy is the shorter of the two, export chat and file content before the retention window expires. Once retention has removed content, the Compliance API can't return it. These content endpoints serve Claude Enterprise data only.